Picture an inventory agent on the Claude API that reasons about an order, calls a stock-lookup tool, and then receives the tool result in a second request. The second request carries the reasoning from the first one in its context, and that reasoning is charged as input. The carried content is the turn's thinking blocks, which hold the reasoning that Claude produced before the call. A user message made of tool results continues the assistant turn, which is why the earlier thinking is still present. No model is an exception.